**Which skills write a quality register row**

Two skills share the work of maintaining a quality register row in Anthropic's claude-for-manufacturing plugin. Creating the row, updating it and closing it belong to `ncr-writeup`, and the close happens on the user's word. The investigation fields come from a second skill, `root-cause-capa`. The file that fixes this division of labour is `plugins/claude-for-manufacturing/shared/contracts/quality-register-record.md` in the claude-plugins-official repository on GitHub. It is titled "Contract: the quality register record" and is marked contract version 1.